Not every failed Claude API call is the caller's doing. Malformed JSON or a missing `max_tokens` produces a 400, which cannot be retried as is, while a fault inside Anthropic's systems is reported differently. A temporary service issue or a bug in API processing comes back as 500 Internal Server Error, labeled `api_error`. Since that response is retryable, the client should try again and back off exponentially between tries.